Where the workspace ID goes in a download of a Claude skill version's content depends on the cloud. On Google Cloud (Anthropic managed), the curl example embeds it in the URL along with the project:

```
/v1/projects/$ANTHROPIC_GOOGLE_CLOUD_PROJECT/locations/global/workspaces/$ANTHROPIC_GOOGLE_CLOUD_WORKSPACE_ID/invoke/v1/skills/$SKILL_ID/versions/$VERSION/content
```

For Claude Platform on AWS, the URL of the beta Download Skill Version Content example has no workspace segment, and the value of `$ANTHROPIC_AWS_WORKSPACE_ID` is sent in a request header named `anthropic-workspace-id`.